Leadership's first question about variances concerns non-recurring items, so a Claude Cowork prompt for exec slides should have the known one-timers called out on the drivers page, beside the top movers above the materiality threshold. A filler fourth slide is avoided by listing exactly three pages: headline (result vs plan), drivers, and outlook (what carries into the next quarter). These two practices are called anticipating the audience's first question and naming each part of the output.